**Quick one: on which Claude models does every account get its replayed thinking checked against the history?**

Four models do this: Claude Fable 5.2, Claude Mythos 5.2, Claude Opus 5.6 and Claude Sonnet 5.6. The mechanism is the preserved-thinking prefix check. When you send a `thinking` block back to the Claude API, its `signature` ties it to the conversation that came before it, and the API confirms that this earlier content is unchanged. On these four models the check is enforced whatever account you use. The evidence differs by model, though. Claude Fable 5.2 was tested on the Claude API on 2026-11-25, while enforcement on Claude Opus 5.6 and Claude Sonnet 5.6 is the stated rule and has not yet been observed directly.